**Q: I've been building on Claude Managed Agents for a while and keep forgetting three numbers: how many iterations an outcome gets, how many skills fit in a session, and how long the sandbox lasts. What are they?**

An outcome, the self-grading stop condition you set with `user.define_outcome`, is bounded by `max_iterations`. Its default is 3, and the highest allowed value is 20.

Skills are limited to 500 per session, a session being one running instance of an agent in an environment.

Sandbox state is kept for 30 days, counted from sandbox creation. These Claude Managed Agents limits are current as of September 2026.